Developers who want AWS knowledge of artificial intelligence and machine learning available inside their coding assistants can find a plugin aimed at that purpose in the Claude plugin marketplace on claude.com. Its description reads: "Build, train, and deploy AI models with deep AWS AI/ML expertise brought directly into your coding assistants, covering the surface area of Amazon SageMaker AI." The plugin carrying that description is named SageMaker AI.